**The computed plugin version in Claude Code**

Every plugin that Claude Code installs gets a computed version. It has two jobs: it is how Claude Code detects an update, and it names the plugin's cache directory, as in `cache/<marketplace>/<plugin>/<version>/` under `~/.claude/plugins/`. The file `installed_plugins.json` records the version of each install. Both `claude plugin update` and background auto-update compute the version again, and when the result matches the recorded one they leave the cached copy in place.